**Where does the Contract Reasoning skill give me its answer, and how far can I trust the quotes in it?**

The Contract Reasoning skill (`skills/contracts`) in Anthropic's experimental Claude for Healthcare plugin delivers both its plan and its answer in chat. It composes the answer from verified findings, which are cited results filed during the run. The quotes behind the facts were substring-verified at insert time, meaning each one had to appear verbatim in the contract when it was recorded.

The skill's security notes describe one narrow exception. Citations of the `judged` kind cover non-contiguous evidence such as table cells, and they are model-attested with a recorded audit reference rather than substring-verified. The `citations.kind` column records which kind each citation is.